Ellen, a retired teacher, has never asked an AI assistant about hotels and is unsure how much detail a request should contain.

The Wyndham Hotels and Resorts listing in the Claude marketplace offers sample prompts that show the pattern, among them:

- "Find a pet-friendly hotel near Great Smoky Mountains National Park under $175 per night."
- "Compare family-friendly hotels in Orlando with free breakfast and a pool."
- "Show me airport hotels near LAX for an early morning flight."
- "Which Wyndham hotel near a beach in Europe gives me the best value for 100,000 Wyndham Rewards points?"
- "Plan a New England road trip with Wyndham hotels along the route."

Each names a place, and most add a need such as a price limit, an amenity or a points balance. With the plugin added to Claude, Ellen can write her own request the same way.